**Extended output beta for batches**

Extended output is a Claude API beta that raises a model's output ceiling when requests run in batches. It lifts the limit from 128K to 300K tokens for Claude Opus 5.5, Claude Opus 5, Claude Opus 4.8, Claude Opus 4.7, Claude Opus 4.6, Claude Sonnet 5.5, Claude Sonnet 5, Claude Sonnet 4.6 and Claude Haiku 5.5. The beta is not available for Claude Mythos Preview, Claude Opus 5.6, Claude Opus 4.5, Claude Sonnet 5.6 or Claude Haiku 4.5.